`MessageParam::user` in the Anthropic Rust SDK (beta) accepts an array of content, so one user message to Claude can hold images, documents and text together. Every `ImageBlockParam` or `DocumentBlockParam` in the array is converted with `.into()`. Text is written with `ContentBlockParam::text()`, with no conversion call.

```rust
let chart = tokio::fs::read("chart.png").await?;
let question = MessageParam::user([
    ImageBlockParam::from_bytes(chart, Base64ImageSourceMediaType::Png).into(),
    DocumentBlockParam::from_file_id("file_abc123").into(),
    ContentBlockParam::text("How do these compare?"),
]);
```